`extraKnownMarketplaces` is the Claude Code managed settings key that registers a plugin marketplace on each machine in an organization. A marketplace is a catalog of plugins that Claude Code fetches from a git repository, a URL, or a local path. Most organizations list two marketplaces under this key: the official one, whose GitHub repository is `anthropics/claude-plugins-official`, and their own. They also allow both sources in their policy. With both allowed and both registered, every machine in the fleet has the two catalogs available for installing plugins.